**I live in the terminal. Must I click through the Console to watch a Managed Agents session?**

No. The `ant` CLI has a command for connecting to a Claude Managed Agents (beta) session:

```
ant beta:sessions connect
```

It supports two ways of working. You can follow the session right in your terminal, or you can have the CLI open the session viewer, the same Claude Console interface with the timeline, transcript and Inspector panel that you would otherwise reach from the Sessions page at `platform.claude.com/sessions`.